Two pricing rules shape a bill under fallback credit, the Claude Platform beta (header `fallback-credit-2026-07-01`) for retrying a refused request on another model. First, the credit values the cache at the 5-minute cache write price. Second, the discount reaches only the credited cached tokens, meaning those that the refused request read from its cache. Every other part of the retry is charged at the usual model prices.